**How do I tell which prefill rule I broke?**

*I'm new to the Claude API. My request to Claude Opus 4.5 ends with an `assistant` message for Claude to continue, and all I log is "400". Do I have to guess?*

No. Log the error's `message`, which says what caused the rejection. On Claude 4.5 and earlier models, two limits on a prefill (that final `assistant` message in `messages`) lead to a 400 error:

- The prefill ends with whitespace.
- The same request sets `output_config.format`, the setting for structured outputs.

Because both cases share the status code, the number alone won't separate them, while the `message` text will. Fix the first by trimming the end of the prefill. Fix the second by removing either the prefill or `output_config.format`.